**Grinding content at a wall**

"Grinding content at a wall" names a mistake in eval hill-climbing, the practice of repeatedly changing a Claude-powered app and re-running a fixed eval. It means adding still more content for a feature whose score hasn't moved in three rounds. At that point the cause needs diagnosis first: the failure may belong to the grader, to the harness that runs the cases, or be structural. Further content waits until that is established.